`subject_prefix: "repo:your-org/your-repo:environment:production"` pins a Workload Identity Federation (WIF) rule to a GitHub deployment environment. It suits GitHub Actions deploy jobs that call the Claude API, because environment-gated deployments carry a `sub` claim of the form `repo:<owner>/<repo>:environment:<name>`. Pair the match with required reviewers on that environment in GitHub.

```json
"match": {
  "subject_prefix": "repo:your-org/your-repo:environment:production"
}
```